**`stop_reason: tool_use` and the fields `id`, `name`, `input`**

A `stop_reason` of `tool_use` marks a Claude Messages API response in which Claude called a client tool, meaning a tool that your code runs. The response has one or more `tool_use` content blocks. In each, `id` uniquely identifies that block, `name` is the tool being used, and `input` is an object with the input passed to the tool.

```json
{
  "role": "assistant",
  "content": [
    {
      "type": "tool_use",
      "id": "toolu_01A09q90qw90lq917835lq9",
      "name": "get_weather",
      "input": { "location": "San Francisco, CA" }
    }
  ]
}
```